**Q: A web search in Claude Code failed with `The following domains are not accessible to our user agent` and a list of sites. Is web search broken for me?**

The message is about the specific sites that it lists, so you can run the search again without them. `The following domains are not accessible to our user agent` comes from the API during a web search, and it names the domains that aren't accessible.

Read the list in the message, then ask Claude to search again without those sites. For example: "Run the same search again, and leave out the domains named in that error."